Seven topics are spread across six skills in one Claude marketplace plugin for WordPress sites: UTM attribution, email follow-up, form notifications that go missing, exit-intent popups shown as a visitor is about to leave, lead magnets for blogs, Gutenberg and Elementor forms, and conversion rate optimization, abbreviated CRO. That plugin is named WordPress Lead Generation & CRO - Automations.app.